**Q: What exactly does Claude see once an account is linked, and how far back?**

In Personal Finance in Claude, Claude sees the following for each account you choose to connect:

- the bank's name
- the account's name, type, and last four digits
- balances and credit limits
- up to two years of transactions

That applies to the accounts you choose to connect and only those. If you link a checking account and leave a credit card unlinked, the card's data isn't visible to Claude through Personal Finance. Your bank password isn't on the list, because you sign in to the bank yourself through Plaid, a service that connects apps to banks. Access to all of this information is read-only.